Priya builds web apps alone and uses Stytch for one of them. She would like to ask an AI assistant to adjust her project's settings while she works, and she wonders whether anything connects the two.

The Stytch plugin does. It appears in the Claude marketplace under the tagline "Manage your Stytch Project," with an "Add to Claude" button on its listing. The plugin provides the Stytch MCP Server, which, according to the listing, enables AI assistants to programmatically manage a Stytch Project, including Redirect URLs, Email Templates and more. The management happens through named tools, such as `createRedirectURL`, `updateEmailTemplate` and `listProjects`. For Priya, the starting step is to open the Stytch listing in the marketplace and select "Add to Claude."